`allowedAdminConsoleOrgUUIDs` (Claude Code v2.1.336 or later) lists the Enterprise Admin Console organizations whose settings a managed machine accepts, and it has to be placed correctly to work. Set it in the MDM policy if the machine has one. Otherwise, set it in a managed settings file. Claude Code ignores the key in four places:

- HKCU
- server-managed settings
- `policyHelper` output
- any source that also sets `forceLoginOrgUUID`